Enabling Claude Tag read-only mode makes a pipeline the main source of Claude's settings. A pipeline here means the scripts or Terraform configuration that call the Claude Tag API, which is in beta and restricted to Claude Enterprise organizations. The mode suits an organization that wants changes to Claude's settings routed through that code. It does not force every change down that path, since its exceptions still let people make some edits manually in claude.ai or Slack.